A publisher of study aids runs a separate website for every school subject. While preparing the chemistry tutor, its developer opens the domain step expecting a value to paste into DNS, and finds a sentence there saying the organization already has 20 domain names.

The tutor is a Linked billing app, part of Claude Platform OAuth (in beta), which bills Claude API requests to organizations that customers link. Normally the **Prove your domain** dialog box in the Claude Console shows a TXT record that demonstrates control of the domain. Sometimes it shows a message in the record's place, and the 20-domain notice is one example of such a message.

Whatever the message says, she can't continue until the problem it describes is resolved. This differs from a domain reading **Not proven**, where a record exists and DNS needs more time. For help with a message, she contacts [Anthropic support](https://support.claude.com/en/articles/9015913-how-to-get-support).